Seeing the value `subscription` in a Claude Code usage record can suggest that the data reaches beyond the Claude Console organization, but it doesn't. Records marked `subscription` and records marked `api` share the same boundary, which is usage authenticated against your Claude Console organization. These two values belong to `customer_type`, one of the dimensions on each record that the Claude Code Analytics API (an Admin API endpoint for daily Claude Code metrics) returns.